**Make PDF** and **Recompile** are Claude Science controls for a `.tex` file that Claude made in the cloud. **Make PDF** is for a file that has no PDF, and **Recompile** is for one whose PDF is out of date. They apply on Enterprise plans, or when the file opens with an **Edit** button. In those cases, opening the file shows its **Source**, along with its **PDF** if Claude compiled one.